**Q: Why did MCP need a whole proposal just about deprecation? What was broken?**

Retirements in the Model Context Protocol had been handled case by case. Implementers could not tell whether "deprecated" and "soft-deprecated" meant different things, or how long either state lasted before removal.

Further retirements were also on the table with no process to follow. Proposals open at the time included consolidating `Resource` and `ResourceTemplate` (#1540) and deprecating roots, sampling, and logging (SEP-2577).

At their April 1, 2026 meeting, the MCP Core Maintainers agreed that the protocol needed "a formal versioning status and a defined deprecation cycle", with the direction agreed and the mechanics still to be determined. SEP-2596, the Specification Feature Lifecycle and Deprecation Policy created on 2026-04-17, supplied those mechanics.